A programmer who enjoys contest math is asked for a remainder of the thirtieth term of a sequence in which each term is a quadratic in the one before. Her first plan is to calculate the term and then divide.

The solver heuristics in Anthropic's math-olympiad plugin (solver_heuristics.md) flag this as a recurrence-specific trap. For a recurrence b_{n+1} = P(b_n), where P is a polynomial of degree ≥ 2, b_n grows doubly-exponentially, and the file warns that b_30 cannot be computed exactly. The prescribed route is to work in ℤ/2^m (or ℤ/p^m) from the start, keeping only remainders modulo that power. The solver then proves b_n ≡ r_n (mod 2^m) by induction on n rather than by computing b_n.